**Keeping a sandbox workspace off the production key**

*Our Anthropic organization has a production workspace and a couple of sandboxes. We finished the customer-managed encryption key (CMEK) setup with AWS KMS. Is there any way to keep the sandboxes from using that key?*

Yes, through an optional condition in the AWS KMS key policy. As the CMEK setup leaves it, the policy lets every workspace in your organization use the key, sandboxes included. The optional condition names the permitted workspaces by compartment ID, and any workspace left off the list can't use the key. List production and leave out the sandboxes. Add a workspace's compartment ID before you attach the key to that workspace. A key that already protects data needs one more policy statement beyond this change.